Resumable Messages, a beta feature of the Claude API, lets one turn span several requests, and billing follows the requests. The API charges for each request of the turn that it serves. A retry is no exception: when the API serves a retried request, that request is billed like the others. The rates depend on the model, and cloud platforms have their own pricing information.